**I have several Claude Code cloud environments now. When I start a session in the app or the browser, which one does it run in?**

Sessions that you start yourself in the Desktop app, the Claude mobile app, or at claude.ai/code use whichever environment the environment selector shows. If you haven't picked one, an organization default set by an Owner fills the selection for you.

Projects are the exception. Threads in a project ignore that selection and use the environment set in the project's settings.

The choice only comes up once you have more than one environment. While **Default**, the environment that onboarding sets up, is the only one available, every Claude Code cloud session runs in it. Sessions started from the CLI choose separately, beginning with your `/remote-env` pick.